**Can one session know what the others are doing?**

*I thought each conversation in Claude Desktop's Code tab was sealed off, so I've been copy-pasting updates between them. Is there a better way?*

There is. Claude can list your other Code tab sessions, read what each has been doing, and send messages between them. Ask in plain language, for example "which session touched the auth refactor?", "what did the API session conclude?", or "tell the payments session the schema changed".

Claude can also rename or archive sessions on request, such as archiving those whose PRs have merged. This covers the sessions the desktop app runs itself (local, SSH, and WSL), not cloud, terminal CLI, or VS Code extension sessions.